**Why a WSL session shows the remote host policy message**

Claude Desktop has no separate wording for a policy problem in a WSL (Windows Subsystem for Linux) Code session; it reuses the message that sessions over SSH show for a remote host. In version 18.19841.0 or later, the session displays it if Claude Code doesn't apply the policy values and a policy limit is missing. Where an SSH session's message names the host, the WSL session's message identifies the distribution, written as `wsl:<distribution>`.